**Q: I heard Stripe rolled Claude Code out to well over a thousand engineers without anyone having to configure it. Is that right?**

Yes. According to Anthropic's article "The path to an AI-native SDLC: where and how to start," published December 17, 2026, Stripe deployed Claude Code to 1,370 engineers with a zero-configuration setup that worked immediately on every developer's machine. The authors cite Stripe under their first prerequisite, which is that a team uses Claude Code on real work every week. Their advice to organizations rolling Claude Code out for the first time is to make setup easy, and Stripe's deployment is their example of doing so.